Automation alone does not keep test data away from the session that proposes changes in an eval hillclimb for a Claude app. If generated HTML contains a held-out transcript, the session sees it the moment it opens the page for a check. That session reads no transcripts directly, which is why a custom results page beyond `report.html` is generated by a build script, and it is also why the script must leave held-out content unembedded.